**Design note: a connector adoption dashboard**

The dashboard reads from `GET /v1/organizations/analytics/connectors`, the Get Connector Usage endpoint of the Claude API. Our organization is on a Claude Enterprise plan, which the endpoint requires, and the job runs with an API key that has the `read:analytics` scope.

**Breakdowns.** Three tabs map to the three dimensions that `group_by[]` supports: `product` for product surfaces, `rbac_group_id` for RBAC groups and `user_id` for members. Other dimensions return 400, so the tab list is fixed. Each grouped row includes the requested dimension's value as an additional field, and the dashboard uses that value as the row label.

```
GET /v1/organizations/analytics/connectors?date=2026-06-20&group_by[]=product&limit=1000
```

**No share-of-total column on the group tab.** A user is attributed to every RBAC group held at any point during each covered UTC day. Group rows therefore overlap and can add up to more than the org-level totals, so percentages of a whole would mislead. The headline figure comes from a request without `group_by[]`.

**Fetching.** The job sets `limit=1000`, the largest page size (the range is 1 to 1000 and the default is 100). It sends each response's `next_page` cursor back in `page`, and the same loop serves grouped and ungrouped requests.

**Freshness.** Data typically arrives with a 1-day lag, which varies by query. If a date is too recent, the error names the latest available day, and the job retries with that day. Because figures may be revised by a few percent over the following days, the job fetches recent days again and overwrites the stored values.